Having to sign in to the `ant` CLI again while working in Claude Code can trace back to the Bash sandbox. With the sandbox enabled, a call made inside it is unable to store a renewed OAuth token. Check the `expires` value that `ant auth status` prints; if that time is already past, an unsandboxed call should come before any sandboxed one. The `!` prefix provides it, so the user types `! ant models list`.